**The browser use tool after a Claude Opus migration**

The browser use tool handles tasks that take place inside webpages, and Claude Opus 5.6 supports it. For Messages API code coming from Claude Opus 4.7, 4.6, 4.5 or 4.1, this support is new: it is one of the changes introduced by models released after those versions and included in Claude Opus 5.6. Teams on those older models can consider it for in-page work once they have migrated.